# Design note: monthly chargeback from claude.ai project tags

**Goal.** Each department pays for the work in its own claude.ai projects. We label every project with a project tag, using the key `cost_code` and a value such as `CC-4410`, and pull cost from the Usage and Cost Analytics API grouped by project and by that tag.

**Dependency.** Both groupings are beta features. They are offered solely to Claude Enterprise organizations that have access to project tags, so confirming that access comes first.

**Request window.** A request grouped by project, by project tag or by both can cover no more than 31 days. The same ceiling holds with a project or tag filter, with daily (`1d`) buckets and on the usage endpoint. We therefore send one request per calendar month and build quarterly figures from three saved months. Shorter buckets and other dimensions have their own limits.

**Tagging at creation.** Usage is attributed to whatever value the project had at the time of the usage. A tag added in the third week of a month leaves the first two weeks where they were. Our process sets `cost_code` on a project before anyone begins working in it.

**Restatements.** There is no fixed date on which a month becomes final. Its total for a project or a tag value can shift later, even when the rows summed correctly on the first pull. We store every monthly report, request the same month again afterward and compare the rows.

**Trust in the labels.** The attribution is self-reported. People pick the project they work in and the tags it carries, and Claude doesn't verify that the work belongs there. We ask department owners to review their charges for work that was done in the wrong project.